An agency builds shopping assistants for many online stores on Claude Managed Agents, with one memory store per shop. The lead developer plans a nightly script that starts a memory cleanup for every shop in quick succession, and she wonders how fast she is allowed to launch those jobs.

Each cleanup is a dream, an asynchronous job that turns a memory store and past session transcripts into a new, reorganized store. While dreams are in research preview, default rate limits apply to dream creation. Her script's calls to `client.beta.dreams.create` in the Python SDK count as dream creation, so the nightly run has to fit within those defaults. If the agency's volume calls for more, the way to ask for higher limits is to contact support at https://support.claude.com.